A single amount, entered in the organization's billing currency, caps Claude Tag's monthly usage across all paired workspaces. It resets when each month begins, and an admin can adjust it whenever needed. This amount is the Claude Tag spend limit, and it is entered on the usage page at `claude.ai/admin-settings/usage/claude-tag`. Not every organization has access to that page, and reseller-billed organizations don't set a limit this way.